The proposal-builder skill, part of Anthropic's Small Business plugin in the GitHub repository anthropics/knowledge-work-plugins, includes a reference file at `small-business/skills/proposal-builder/reference/gotchas.md`. The file lists failure modes that "lose money or lose the job." Its premise is that proposals are binding documents, so a mistake in one has a dollar value attached. Each entry explains why the mistake matters and pairs a bad way of handling it with a good one. The entries cover topics such as quantities guessed from photos, invented rates and weakened deposit terms.